As his recipe app gained users, Owen started drafting a request asking for his company to be moved up from its starting level on the Claude API. He assumed each step toward different limits needed someone's manual approval, and his growth plan also assumed that the steps would continue indefinitely.

Neither assumption matches how usage tiers work. A usage tier is the level that defines an organization's spend limits and rate limits on the Claude API. Organizations advance through tiers automatically, based on usage thresholds. That automatic advancement has a ceiling, though: it goes only up to Tier 4.

Owen can drop the draft, since reaching the usage thresholds is what moves his organization forward through Tier 4. His growth plan should not count on automatic advancement past that point. To see which tier his organization currently holds, he can check the Claude Console.